**Smoke test fails: run Claude Code, query analytics, empty result**

*My end-to-end check runs a short Claude Code session, sleeps five minutes, then asserts that the session appears in the Claude Code Analytics API. Always red. How long should the sleep be?*

Five minutes will never pass. Activity typically shows up in the Claude Code Analytics API within 1 hour after it completes, and responses deliberately include only data older than 1 hour. That cutoff keeps pagination results consistent while you page through a day with the `next_page` cursor.

Split the check in two: generate the activity, then verify it in a later job that runs more than an hour afterward. Leave some margin, since the 1-hour arrival time is typical rather than guaranteed. Also confirm that the test session runs on the Claude API, because subscription sign-ins aren't reported here.